`input_transformations` becomes a record of lost reasoning when a Claude API request sets `thinking.block_binding.prefix_mismatch_behavior` to `"drop_block"` (beta header `thinking-binding-controls-2026-08-01`). Every thinking block dropped for failing the preserved-thinking prefix check gets an entry with `reason: "prefix_binding_mismatch"`. The entry's `path` locates the block. A `path` inside a kept turn, meaning a turn that follows the compaction block (beta, `compact-2026-09-04`), shows that some condition for keeping that turn's thinking valid did not hold, for instance because `system` or `tools` changed or a kept message was edited.